**List, sort by timestamp, and still miss the EFS change**

Listing all user profiles on Claude Platform and sorting them by `updated_at` looks like a way to spot Enterprise Frontier Safeguards (EFS) changes, yet both halves fall short. A status change may leave that timestamp untouched (Java and PHP call it `updatedAt`; C# and Go call it `UpdatedAt`). List results also return the status field `programs.efs` as `null`, which Ruby shows as `nil`, Java as `Optional.empty()`, and Python and Rust as `None`. The real value comes from retrieving the individual profile:

```http
GET /v1/user_profiles/{id}
```